The beehiiv connector for Claude, which connects a user's beehiiv workspace to Claude, includes tools for communities, podcasts and segments. Its community tools include `ban_community_member` and `create_community_invite`. On the podcast side it lists `delete_podcast_episode` and `delete_podcast_show`. For segments there is `add_segment_to_newsletter_list`. Each of these five names appears in the tool list that the connector's Claude marketplace page publishes.